# Memo to a new teammate: generating long documents with the Anthropic Python SDK

You asked why our long-form generation calls to the Claude API stream while the short ones do not. Here is the reasoning, along with the settings involved.

A non-streaming call leaves the connection idle while it waits, and some networks might drop idle connections after a period of time. The request can then fail or time out without any response arriving. So avoid pairing a large `max_tokens` with a non-streaming call, and consider the streaming Messages API whenever a request will run long. The SDK softens the problem on some networks with a TCP socket keep-alive option. Keep in mind that a custom `http_client` passed to the client can override it.

The SDK also guards against very long waits. If it expects a non-streaming request to exceed roughly 10 minutes, it raises `ValueError`. Setting `stream=True` disables that error, as does overriding `timeout` at client or request level.

Streaming has a limit of its own. Once a stream has started, 5 minutes without data makes it fail by default. Adjust this through `with_options()` on the streaming request, where `None` removes the limit:

```python
from anthropic import Anthropic

client = Anthropic()

stream = client.with_options(timeout=None).messages.create(
    max_tokens=1024,
    messages=[{"role": "user", "content": "Draft the outline."}],
    model="claude-opus-5-6",
    stream=True,
)
```

We set it per request because a `timeout` on the client also changes the limit for non-streaming requests.

Other values are accepted too. A float counts seconds, so `timeout=20.0` is 20 seconds. For individual read, write and connect values, `import httpx2` and build an object, as in `Anthropic(timeout=httpx2.Timeout(60.0, read=5.0, write=10.0, connect=2.0))`.